# Terminal Lab: Reproducing Three Leaf Hashes with Bash and OpenSSL

You can confirm how the Access Transparency transparency log (beta) hashes a leaf without writing a program. A leaf entry is a version byte followed by canonical JSON of the event, and its hash is `SHA-256(0x00 || entry)`. The hash input is therefore `0x00`, then the version byte, then the JSON, with no trailing newline.

```bash
json='{"accessed_at":"2025-07-08T18:39:58Z","accessor_department":"Trust & Safety","actor":{"email_address":null,"type":"anthropic_actor"},"created_at":"2025-07-08T18:40:00Z","id":"activity_01GPXmAhizavrUuoXNn3tzeA","organization_id":"org_015gtSHLz269eTwgrH8NX5yk","organization_uuid":"25f6429a-3293-49bf-afed-cb312911554b","reason_code":"safety_review","resource_details":{"id":"msg_01HXAMPLE12345678","parent":null,"type":"message"},"type":"anthropic_access","workspace_id":"wrkspc_01PaGUP2rbg1XDh7Z9W1CEpd"}'

digest() { openssl dgst -sha256 -binary | base64; }

{ printf '\000\001'; printf '%s' "$json"; } | digest
# 6ro7vTcFq+sYDZiiGvZaFetUIoMSLig3DGDrCKK1HFU=

{ printf '\000\002'; printf '%s' "$json"; } | digest
# 1iKC1LbEakcNTfp8OwW4LtItQu4+/K/pzaDDLVIA5XE=

old='"workspace_id"'
new='"user_profile_id":"uprof_01H7Z9W1CEpdPaGUP2rbg1XD","workspace_id"'
{ printf '\000\002'; printf '%s' "${json/"$old"/$new}"; } | digest
# onAlpkDfdXmHPvbffiTpHAgBacf/mJCzTfNDibDrYp4=
```

**First two commands.** The JSON has the 11 required keys and no optional field. Such an event is rebuilt under every leaf version, currently `0x01` and `0x02`. The JSON is identical in both entries, yet the hashes differ because the version byte is part of what gets hashed. The event verifies if its inclusion proof matches either result.

**Third command.** The substitution places `user_profile_id` in sorted position, after `type` and before `workspace_id`, giving 12 keys. Version `0x01` has no such field, so an event served with a string `user_profile_id` is rebuilt under `0x02` alone.

**A byte to keep straight.** The `\001` in the first command is the schema version inside the entry. It is unrelated to the `0x01` prefix used for interior Merkle tree nodes, which hash as `SHA-256(0x01 || left || right)`.